A key-policy mistake on an AWS KMS key shows up as an error on the very request that attaches it to a Workspace on Claude Platform on AWS, because validation happens at that moment. On this platform the organization's own key has to be single-Region and share the Workspace's Region, and one held in a different AWS account can be attached only through an update to an active Workspace. In the Anthropic Terraform provider, the key's ARN is the value given to `external_key_id` on `anthropic_workspace`.